Slow verdicts affect a whole Claude Enterprise organization: with Inference hooks enforcing, each governed request takes longer by one round trip to the AI security server. For that reason the server should answer fast and be load-tested before a large organization depends on it. Two further waits apply: checked uploads pause for a verdict if file checks are enabled, and responses that produce a tool call frame pause if **Validate tool calls** is enabled. Both of those waits remain in shadow mode.